**Zoom Team Chat card won't render. Probably my JSON?**

Quite possibly, yes. An invalid JSON payload is one of the two common causes that the Zoom plugin's team-chat skill lists for a card not rendering, under "Message Rendering Issues" in its error-codes reference. The Zoom plugin is a partner-built Claude plugin in the anthropics/knowledge-work-plugins repository.

The other listed cause is unsupported component types. A payload can be well-formed JSON and still include a component type that is not supported. Validate the JSON, and if it turns out to be fine, go through the component types that the card uses and check each one for support.